**Expected exceptions in MCP tools**

Expected exceptions are the failures an MCP tool's author can foresee, such as a lost connection or a timeout when calling an outside API. These are the ones a tool should catch. Each gets replaced with an error message written by the author, which in version 2 of the MCP Python SDK means raising a `ToolError` from the `except` block so the text reaches Claude. Catching every possible exception isn't required. The SDK records the uncaught ones in the MCP server's log, where the developer can investigate them.